An engineer has decided to collapse a dispatcher and its specialists into one agent, but he is stuck on a basic question: which existing piece should survive as the one that talks to the customer?

The single loop plan in the support-desk example of Anthropic's single-agent-loop-kit repository answered this for its sample support app. In the "as-tool" example run, audited 2026-10-09, the router received the verdict `main`, meaning it is the agent that becomes the single loop. The plan's reason was one sentence: "It routes every request and already writes the final reply, so it is what becomes the single loop."

The evidence cited was `app/orchestrator.py:65-92` and `router.md:25`, and confidence was high. The other six agents were given `merge`, `fold`, `as-tool` or `keep` verdicts around it.